**Q: I've built plenty of responsibility charts. I assume the one from Anthropic's Operations plugin puts steps in rows and the four RACI roles in columns?**

Yes, that is how the `/process-doc` skill's standard operating procedure (SOP) template lays it out. Every step of the process gets its own row, and the four roles are defined as Responsible (who does it), Accountable (who owns it), Consulted (who to ask) and Informed (who to tell). The template's table looks like this:

```markdown
### RACI Matrix
| Step | Responsible | Accountable | Consulted | Informed |
|---|---|---|---|---|
| [Step] | [Who does it] | [Who owns it] | [Who to ask] | [Who to tell] |
```

In the document, the matrix sits after Scope and before Process Flow.